After a week of loading a command-preview add-on by hand for each Claude Code session, a data analyst wants it installed properly, and she wants to know how to take it out again if it gets in the way.

The add-on is the Blast Radius mod, which holds risky shell commands until she chooses Proceed or Cancel. The `claude-code/mods` folder of the claude-code-playground repository works as a local marketplace named `claude-code-playground-mods`. From inside that folder in her clone, she adds the marketplace and installs the mod at user scope:

```bash
claude plugin marketplace add ./
claude plugin install blast-radius@claude-code-playground-mods --scope user
```

The `./` points at the current folder, so she must be in `claude-code/mods` when she runs the first line. Removal uses the same name and scope:

```bash
claude plugin uninstall blast-radius@claude-code-playground-mods --scope user
```